**Sections that are blank even for the publisher**

If part of a live page is empty for you as well as for every other viewer, check the tool names in the page. A Claude Code artifact that calls tools its MCP connector doesn't expose gets no data in those sections. One way this arises is a page naming individual tools behind a gateway-style connector, which exposes just a few tools itself. The remedy is to have Claude correct the names and republish the artifact. It concerns connector-backed pages on claude.ai (Claude Code v2.1.209 or later; Pro, Max, Ultra, Team, and Enterprise plans).